You corrected the domain in `config.yaml`, yet the proxy of your Claude Platform MCP tunnel (research preview) keeps reporting `no route for host`. An edit without a restart is enough to cause that line, so run `docker compose restart mcp-proxy`. Should the message persist, compare the configured value character by character with the domain on the tunnel detail page. The setting that must match it exactly is `tunnel_domain`.